`sessions.create()` in Claude Managed Agents (beta) has no outcome field, so `outcome`, `rubric` and `description` do not belong among its arguments. An outcome, the statement of what "done" looks like plus the rubric a grader applies, is always delivered as a `user.define_outcome` event. That event can be sent after the session is created or placed in the session's `initial_events` array at creation.